Staff at a conference-planning company fill in a trip template inside their AI application. They stall at the destination field, unsure which entries are valid. Jun, who maintains the client, is about to hard-code a list of cities into the form.

He doesn't need to keep that list himself. The template is a Model Context Protocol (MCP) prompt, a reusable template whose arguments the user supplies. Like MCP resources, prompts support parameter completion. The method is the same one that resource templates use, `completion/complete`: for a prompt it suggests argument values and returns an array of suggested values.

With a server that supports completion, Jun's client sends `completion/complete` for the `destination` argument of the `plan-vacation` prompt and shows the returned values as choices. The planners discover valid argument values from the server's suggestions.